**Is something missing above us?**

Three friends build a chess-coaching app on the Claude API. One of them previously worked at a large firm where every Claude organization sat under a company-wide one. He finds nothing like that in their own setup and wonders whether they skipped a step.

They may not have skipped anything. What he remembers is a parent organization, which a company with Claude Enterprise normally has. The parent holds linked organizations, and each of those can be a Claude Console organization (for building with the Claude API) or a Claude Enterprise organization (for using Claude apps such as claude.ai).

A parent is not required for API work. A Claude Console organization can stand alone, with no parent, so the chess team can keep managing theirs directly in the Claude Console.